**Q: A teammate told me only the meeting host can pull raw screen share frames through the Zoom Meeting SDK on Windows. Is that true?**

No. The Windows Meeting SDK guide in the partner-built Zoom plugin for Claude (anthropics/knowledge-work-plugins) says the app needs recording permission, and it can have that by being host, being co-host, or having been granted recording permission. Permission is one of two requirements. The app must also call `StartRawRecording()` on the meeting's recording controller before it subscribes to the share; raw data access depends on that call coming first.

```cpp
SDKError err = g_recordController->StartRawRecording();
// ...then create the renderer and subscribe:
err = g_shareRenderer->subscribe(userId, RAW_DATA_TYPE_SHARE);
```

Here `g_recordController` is an `IMeetingRecordingController` and `g_shareRenderer` is an `IZoomSDKRenderer`.